`maskClaims` narrows JSON Web Token (JWT) masking in Claude Code's `sandbox.credentials.envVars` setting. It is an array of strings with at least one claim name, and it requires `decode` on the same `mask` entry. Claude Code masks only the named top-level payload claims and rebuilds the token around the modified payload, so other claims stay readable. If none of the named claims matches, the variable passes through unmasked with a warning.

```json
{
  "name": "SERVICE_JWT",
  "mode": "mask",
  "decode": "jwt",
  "maskClaims": ["api_key"]
}
```